**`ANTHROPIC_BEDROCK_REGION_PREFIX`**

`ANTHROPIC_BEDROCK_REGION_PREFIX` is an environment variable for people who use Claude Code with Bedrock. It was added in Claude Code 2.1.224 on August 7, 2026. Setting it tells Claude Code to prefer a specific cross-region inference profile. That preference takes the place of the profile that would otherwise be derived from the `AWS_REGION` variable.